`memo_task.md`, the weekly memo prompt of the Research Desk (a Claude Managed Agents workshop sample in Anthropic's anthropics/cwc-workshops repository), has the agent write its memo to two places. The first path below is a session output file, and the second is in the desk memory, the desk's shared memory store:

```
/mnt/session/outputs/weekly-memo.md
/memos/<today>-weekly.md
```

The prompt's last numbered step adds: "Your final reply is the memo itself."